`[settled]` is one of three tags that the privacy-legal reg-gap-analysis skill, in Anthropic's claude-for-legal repository, applies to citations drawn from model knowledge. It marks stable, well-known statutory and regulatory references that are unlikely to have changed. The skill's examples are GDPR Art. 33, CCPA § 1798.100 and FTC Act § 5. A citation with this tag should still be verified before filing, though at a lower priority.